Noor leads a sales team whose members tag Claude for account summaries, reply to it in threads and ask it to remind them about follow-up calls. The team also has Claude run a pipeline recap every Monday. She wants to know where each habit shows up in the spending figures.

The Claude Tag analytics page at `claude.ai/analytics/claude-tag` sorts these into two categories. **Engaged** covers threads where someone @-mentioned Claude, replied to Claude, or asked it for a reminder, so the summaries, the replies and the follow-up reminders all land there. **Scheduled** covers recurring scheduled work, which is where the Monday recap belongs. Both are billed categories, and each shows its approximate share of channel spend over the period Noor picks.